**Q: With `sshClientPath` set, where do `ssh-keygen` and `ssh-add` come from?**

A: Claude Desktop looks beside the pinned program first. `sshClientPath` (Claude Desktop 1.46388.1 or later) holds the absolute path of the `ssh` program, and the app takes `ssh-keygen` and `ssh-add` from that program's directory when they exist there. If they aren't in that directory, the two tools follow different fallback rules:

* `ssh-keygen` comes from the user's `PATH`.
* `ssh-add` comes from the operating system's own OpenSSH, or else from the `PATH`.

To have Claude Desktop use one OpenSSH installation for all three programs, keep `ssh-keygen` and `ssh-add` in the same directory as the pinned `ssh`.